A warehouse dashboard in C# needs the contents of a CSV stored on Claude Platform. The developer called the fetch method and tried to treat the result as text, only to find an object that is neither a string nor a byte array.

In the Anthropic C# SDK, `client.Files.Download`, the Claude Files API method that fetches a file by its ID, returns an `HttpResponse`. The body has to be read from that response, and there are two methods for doing so. `ReadAsString()` suits the dashboard, which wants the CSV as text, while `ReadAsStream()` gives a `Stream` that can be copied elsewhere.

```csharp
using var download = await client.Files.Download("file_011CNha8iCJcU1wXNR6q4V8w");
await using Stream body = await download.ReadAsStream();
```

The snippet shows the stream form. `client.Files` requires SDK 12.41.0 or later and is called with no beta header.